A data engineer at a publishing house is designing a warehouse table for the organization's Claude events and needs the shape of what she will load. The Activity Feed of the Compliance API (`GET /v1/compliance/activities`) returns a `data` array of activities plus three paging fields: `has_more`, `first_id`, and `last_id`.

```json
{
  "data": [
    {
      "id": "activity_01DeFgHjKmNpQrStUvWxYzAb",
      "created_at": "2026-04-10T08:09:10Z",
      "organization_id": "org_01Wv6QeBcDfGhJkLmNpQrSt8",
      "organization_uuid": "abcdef01-2345-6789-abcd-ef0123456789",
      "actor": {
        "type": "user_actor",
        "email_address": "user@example.com",
        "user_id": "user_01TuVwXyZaBcDeFgH2JkLmN4",
        "ip_address": "192.0.2.34",
        "user_agent": "Mozilla/5.0..."
      },
      "type": "claude_chat_created",
      "claude_chat_id": "claude_chat_01CdEfGhJkMnPqRsTuVwXyZa",
      "claude_project_id": "claude_proj_01KGp4eZNug9ri4kE35RSppq"
    }
  ],
  "has_more": true,
  "first_id": "activity_01DeFgHjKmNpQrStUvWxYzAb",
  "last_id": "activity_01DeFgHjKmNpQrStUvWxYzAb"
}
```

The `actor` object says who acted, here a `user_actor` with an email address, user ID, IP address, and user agent. The top-level `type` says what happened. Fields such as `claude_chat_id` and `claude_project_id` depend on the activity type, so her table needs room for columns that vary between rows.